An operations associate proofing a results note finds long web addresses pasted as plain text, and one leads to the wrong page. The earnings-analysis skill in Anthropic's anthropics/financial-services repository covers this in its mandatory citation checks. All URLs in the earnings update report must be clickable hyperlinks, and no raw URLs may be displayed. The links must be tested and working, meaning Ctrl+Click opens the correct page. The skill also says where certain links point. All SEC filings are hyperlinked to the EDGAR viewer. All earnings materials are hyperlinked, namely the release, the transcript and the presentation. Prior guidance is hyperlinked to the prior quarter's materials. To bring the note into line, he converts each pasted address into a formatted link, opens every one to test it, and corrects the link that misdirects.